# How to hold a multi-turn conversation with the advisor tool in Python

The advisor tool is a beta Messages API feature in which the request's model (the executor) asks a second model (the advisor) for guidance. To continue a conversation, return the whole assistant content in the next request, with `advisor_tool_result` blocks exactly as received. This Python SDK example pairs a Claude Sonnet 5 executor with a `claude-opus-5-6` advisor:

```python
client = anthropic.Anthropic()

tools = [{"type": "advisor_20260301", "name": "advisor", "model": "claude-opus-5-6"}]
messages = [{"role": "user", "content": "Write a rate limiter in Go."}]

response = client.beta.messages.create(
    model="claude-sonnet-5",
    max_tokens=16000,
    betas=["advisor-tool-2026-03-01"],
    tools=tools,
    messages=messages,
)

messages.append({"role": "assistant", "content": response.content})
messages.append({"role": "user", "content": "Now add tests."})

response = client.beta.messages.create(
    model="claude-sonnet-5",
    max_tokens=16000,
    betas=["advisor-tool-2026-03-01"],
    tools=tools,
    messages=messages,
)
```

Advice from `claude-opus-5-6` arrives encrypted, as an `advisor_redacted_result`. On the following request the server decrypts it and places the advice in the executor's prompt. Your code does the same thing whichever advisor model it uses.

A later request may leave the advisor out of `tools` even though earlier result blocks remain in `messages`. The API accepts them and preserves them, and the executor simply has no advisor to call in that request. Two conditions must hold: every advisor call has already completed, and the request still carries `advisor-tool-2026-03-01`, which the API requires in order to accept those blocks. That header does nothing for thinking blocks. Removing the tool invalidates any thinking blocks in the history, which can lead to a 400 error if the executor model runs the prefix check.